**Claude for Teachers includes the Learning Commons connector, so I figured our teachers would have it switched on the moment the district organization went live. Isn't that how it works?**

No. In a Claude for Teachers organization set up by a school or district, no connectors are on by default. An admin decides in Organization settings which connectors teachers can reach. The Learning Commons connector, which brings state standards, underlying learning components and progressions, and high-quality curricula, is included with the offering at no cost, but being included doesn't mean it starts enabled. If teachers can't find a connector, check whether an admin has made it available. Also check roles, because the role assigned to a teacher controls which connectors that teacher can use.